A new hire at a logistics firm opens a terminal on her company laptop, types `claude`, and is back at the shell prompt with an error before she can ask anything.

Her organization deploys managed settings, which are the policies an administrator pushes to Claude Code. One deployed source exists on the laptop but couldn't be read, for a reason such as an I/O error rather than the operating system denying access. No other admin source supplies a policy, so Claude Code exits at startup. It won't run without the policy that source may carry. The message reads:

```text
Unable to read managed policy settings.
This machine may require organization login enforcement, but the policy file failed to load.
Contact your administrator.

Detail: <source>: <reason>
```

The closing `Detail:` line names the source that failed and the reason.